**Restart first, then verify a managed computer**

Quitting the app and opening it again is the first step in checking newly deployed settings on a managed computer, such as one prepared for Cowork (local mode) under the Claude Enterprise HIPAA configuration. Tests of sign-in limits, extensions, local MCP servers and monitoring content come after that restart. The reason is timing: startup is the moment at which Claude Desktop applies the keys of the Claude Desktop policy.